# Decision guide: managing Claude for M365 from the Enterprise Admin Console

An organization can manage the Claude for M365 Office add-ins from the Enterprise Admin Console while members connect to its own provider, such as a gateway or Foundry resource. Members sign in with a Claude account, so the arrangement borrows some rules from Claude account sign-in and some from third-party platform deployments. These questions show what to expect.

**Which traffic carries Claude account identifiers?** Three kinds do: feature-flag requests, usage events, and the session records kept by Sentry, which count sessions and crashes. Each carries the identifiers that apply to a Claude account sign-in.

**Will model requests name the member?** The identifiers on them contain neither an account ID nor an email address. One qualification applies: with Microsoft sign-in, the token that the add-in sends to your gateway or Foundry resource does identify the member.

**What goes into error reports?** That depends on timing. Before a member connects to your provider, reports sent to Sentry follow the Claude account rules and include the account ID. After the connection, they follow the third-party platform rules.

**Do members rely on dictation or icon search?** Neither is available to members managed this way.

**Where do attachments and traces go?** Attached files are not uploaded to Anthropic, and the add-in does not send these members' diagnostic traces to `api.anthropic.com`.

**Can the analytics setting quiet things?** No. The organization's setting that turns off third-party analytics does not apply to these members, and no add-in setting stops their usage events or error reports. Blocking the Sentry host from the network allowlist is possible, but crash reports sent to Anthropic continue.